**The `connector_request_approved` error**

`connector_request_approved` is an error code that the Claude API's Deny Connector Request endpoint (`POST /v1/organizations/connector_requests/{directory_connector_id}/deny`) returns with HTTP status `400`. It means that the Connector Request, the members' gathered requests for one directory connector, is already `approved` and no member is waiting on it, so it cannot be denied. If members should not be able to ask for the connector again, set a Connector Request Block instead. The endpoint is in the beta Connectors API, available to Claude Enterprise organizations only, not to Claude Platform (Claude Console) organizations or those with HIPAA readiness enabled.